**Jotform's form-building and editing tools**

The Jotform connector for Claude lists named tools, and eight of them concern building and editing forms:

- `create_form`
- `edit_form`
- `create_quiz`
- `clone_form`
- `create_smart_pdf_form`
- `open_form_builder`
- `display_form`
- `assign_form`

All eight names appear in the Tools list of Jotform's Claude marketplace listing. That same list also holds tools for submissions, apps and other tasks.